Each Monday, Leila, a quality engineer, wants to rerun the evaluation checks her team has stored in DataHub and see the answers they produce so those answers can be assessed. She would like to ask for this in ordinary language.

The DataHub Skills plugin in the Claude marketplace has a skill named `datahub-evals` that runs DataHub's saved evals (evaluations) and reports the answers for judging. It triggers on requests such as these:

```
run our evals
run the eval suite
run eval urn:li:eval:...
how are our evals doing
```

For her Monday routine, Leila can write "run the eval suite". When she cares about a particular eval, the third form fits: it names the eval by an identifier beginning with `urn:li:eval:`, and the dots stand for the rest of that identifier.